The skill pyvar-arch-api-gateway is the one item included in the Pyvar Arch API Gateway plugin on the Claude marketplace. It holds architecture notes written for contributors to the pyvar codebase, which is at github.com/fibtecltd/pyvar. The notes describe how the pyvar API gateway is built. Among the topics they cover are the gateway's FastAPI routers, its route conventions and its Pydantic v2 request models.